**Q: Option name for turning on file checkpointing? Need both Python and TS.**

In the Python Claude Agent SDK, pass `enable_file_checkpointing=True` to `ClaudeAgentOptions`:

```python
options = ClaudeAgentOptions(enable_file_checkpointing=True)
```

In the TypeScript SDK, set `enableFileCheckpointing: true` in the options you give to `query()`:

```typescript
const opts = { enableFileCheckpointing: true };
```

Either form tells the SDK to track file changes for rewinding, meaning it backs files up before the Write, Edit or NotebookEdit tools modify them. This setting alone doesn't give you restore points in the stream: add the `replay-user-messages` extra argument to receive checkpoint UUIDs. If you resume a session later in order to rewind, enable checkpointing on that resumed session's options too.